MotherDuck, an integration in the Claude marketplace that connects AI assistants to a MotherDuck data warehouse, includes two query tools. One is named `query` and the other is named `query_rw`. Its tool list also contains `ask_docs_question`, which appears between those two on the listing page.